# Help desk questions: Claude for Outlook across Outlook clients

These answers cover the Claude for Outlook add-in, which shows Claude in a pane beside the mailbox. Pinning that pane keeps it open when the user changes emails.

**Which clients can pin the pane?**
By Microsoft's account, Outlook on the web, new Outlook on Windows, classic Outlook on Windows, and Outlook on Mac. Outlook.com cannot.

**A user on a supported client sees no pin in a meeting. Is something broken?**
No. Pinning is not offered for appointments and meetings. Tell the user to stay on that event until Claude finishes. The same advice holds for an email wherever the pin is absent.

**Does a pinned pane guarantee Claude keeps going?**
It does not. Claude can still be stopped by pinning while it is mid-task, by changing folders, or by opening a reply, forward, or new email. In organizations that block sensitivity labels, selecting an email with a label that is blocked or cannot be checked can stop it too.

**How does a Windows or web user uninstall it?**
Select More Apps on the navigation bar or All Apps on the ribbon, then Add apps, then Manage your apps. Beside Claude, choose More options and Remove. Classic Outlook labels the button after All Apps as Add Apps or Get Add-ins, according to version or account type. Get Add-ins brings up the Add-Ins for Outlook dialog, so removal happens there.

**And a Mac user?**
Send them to https://aka.ms/olksideload in a browser. That address opens the Add-Ins for Outlook dialog, where they can remove Claude.